Before toggling a Claude Code plugin, Wen habitually opens each of her settings files and searches for the plugin's name so she knows where to make the change. She maintains several repositories, and the searching adds up.

The shell commands `claude plugin enable` and `claude plugin disable` do this lookup for her. Both accept `-s, --scope <scope>`, where the scope is `user`, `project`, or `local` and names the settings file the command writes to. When she leaves the flag out, the command checks the settings files in the order local, project, user and uses the first scope that mentions the plugin.

```bash
claude plugin disable formatter                  # scope auto-detected
claude plugin enable formatter --scope project   # scope stated
```

If `formatter` appears in both her local and user settings, the first command acts on local, because local is checked first.